The `/macro-rates` command in the LSEG Financial Analytics Plugin ends by synthesizing a dashboard with six parts: a macro summary table, the yield curve with slope metrics, the real rate decomposition, a swap spread table, historical context, and an overall macro-rates assessment of 2-3 sentences. Claude is told to use clearly labeled sections and to lead with the overall macro assessment before detailing each component.